AI Query and AI Smart Summary each take two navigation steps from the meeting service in the Zoom Windows Meeting SDK. The Zoom plugin in the knowledge-work-plugins repository from Anthropic gives the final step for AI Query as `GetMeetingAICompanionQueryHelper()` and the final step for AI Smart Summary as `GetMeetingAICompanionSmartSummaryHelper()`. Both methods are called on the AI Companion controller, which an app obtains from `IMeetingService` with `GetMeetingAICompanionController()`.